**Q: In the Claude Code extension for VS Code, is there a setting for whether git-ignored files appear in file searches? And can new chats start in a permission mode I choose?**

The first setting is `respectGitIgnore`. It controls whether .gitignored files are included in file searches, and its default is `true`. The VS Code extension's `respectGitIgnore` configuration was listed in both Claude Code 2.0.30 (October 30, 2025) and 2.0.31 (October 31, 2025). Your second request was covered a few days later. Version 2.0.34, released on November 5, 2025, added an extension setting that configures the initial permission mode for new conversations. Both options belong to the VS Code extension.